**`paths` and `exclude_paths`**

`paths` and `exclude_paths` are optional glob lists in a `.claude/security-patterns.yaml` rule, which extends the per-edit check of Claude Code's security-guidance plugin. `paths` makes the rule apply only to matching files, and `exclude_paths` names files to skip. Both match against the full file path, so prefix project-relative patterns with `**/`.

```yaml
patterns:
  - rule_name: tenant_unfiltered_query
    regex: "\\.objects\\.all\\(\\)"
    paths: ["**/src/tenants/**"]
    reminder: "Multi-tenant code must filter by org_id."
```